**Q: What can I configure on web search in the `anthropic_beta_agent` Terraform resource?**

The Anthropic Terraform provider gives the `tools.agent_toolset_20260401.configs.web_search` block five attributes, and all of them are optional. `allowed_domains` limits results to the listed domains and their subdomains, while `blocked_domains` keeps the listed domains and their subdomains out of results; those two cannot be combined. `enabled` sets whether the tool is available to Claude and overrides the `default_config` setting. `permission_policy` controls whether tool calls are auto-approved or require confirmation. `user_location` gives an approximate user location for localizing search results. The provider is in public beta, so breaking changes may require updates to a configuration.